Having finished reading about designs, a freelance developer is ready to write a first prototype that does a client's routine tasks with AI. He needs models, tools and documentation, plus a way to teach the system the client's procedures.

The next steps in Anthropic's guide "Building effective AI agents" point him to two places. The Claude Developer Platform gives access to the models, tools and technical documentation needed for AI agent implementation, including API documentation, implementation guides and prompt engineering techniques. Agent Skills is where the guide sends builders to learn how to equip agents with specialized knowledge, workflows and tool integrations, which matches his need to bring in the client's way of working. Anthropic presents these resources as useful both for prototyping a first single-agent system, as he is doing, and for scaling to multi-agent architectures.